"Agent count" is the header of the first setup question in the multi-agent-swarm plugin's launch command, a Claude Code slash command shown in the command-development skill of Anthropic's plugin-dev plugin. Claude asks it with the AskUserQuestion tool, and each option pairs a number of agents with a description:

```markdown
Question: "How many agents should we launch?"
Header: "Agent count"
Options:
  - 2 agents (Best for simple projects)
  - 3 agents (Good for medium projects)
  - 4 agents (Standard team size)
  - 6 agents (Large projects)
  - 8 agents (Complex multi-component projects)
```